The `gsc-click-drop-diagnosis` skill belongs to Google Search Console – Automations.app, a plugin of read-only Search Console skills in the Claude marketplace. Its job is to investigate a decline in Google Search clicks or impressions. The plugin's listing says the investigation includes post-migration changes, demand, rankings, CTR (click-through rate) and coverage changes.